**Moving to a later Managed Agents beta with an older file-list loop**

A pagination loop that passes `after_id` to the Files API's `GET /v1/files` and stops when `has_more` is false can keep running on stable response shapes in one case. There the response carries `has_more`, `first_id`, `last_id` and `next_page` together, and `before_id` or `after_id` works as long as neither `page` nor `ids[]` is sent with it. The case is a request with `anthropic-beta: managed-agents-2026-04-01` and no `files-api-2025-04-14`. Switching to a later Managed Agents beta version removes the allowance, so the loop needs `page` and `next_page` first.